**Output missing from raw API bodies in Claude Code's Code Mode**

In Code Mode, a telemetry backend for Claude Code can receive output that doesn't appear in the raw Messages API request and response bodies. That output arrives by way of tool-parameter logging (`OTEL_LOG_TOOL_DETAILS`) and tool-content logging (`OTEL_LOG_TOOL_CONTENT`). The `api_request_body` and `api_response_body` events produced by `OTEL_LOG_RAW_API_BODIES` therefore aren't a superset of what those two variables can send in Code Mode.